**Q: Curious why the `setup` service in the Claude Platform MCP tunnel compose file lists the proxy's image. Copy-paste error?**

It's intentional. In the programmatic access deployment (MCP tunnels are in research preview on Claude Platform), `setup` uses the digest-pinned `us-docker.pkg.dev/anthropic-public-registry/images/mcp-proxy` image and overrides the entrypoint. The relevant lines are these:

```yaml
entrypoint: ["/setup"]
command:
  - init
  - --api-url=https://api.anthropic.com
  - --output=dir:/data
  - --token-version=1
volumes:
  - ./data:/data
profiles: ["setup"]
```

The output directory `/data` is the host's `./data` folder, mounted into the container. The service sits under the `setup` profile, and you invoke it explicitly when provisioning the tunnel:

```bash
docker compose run --rm setup
```